**Questions and Answers on the Asana Connector for Claude**

*What does the connector link?*
It links Claude with Asana. Its Claude marketplace listing on claude.com says it gives access to Asana's Work Graph directly from Claude, to search, create, update, and track tasks, projects, and goals.

*Which listed tools have project or task names without a "_preview" ending?*
There are five. Projects are covered by `get_project` and `get_projects`. Tasks are covered by `get_task`, `get_tasks` and `update_task`.

*Which listed tools do end in "_preview"?*
Three do: `create_project_preview`, `create_task_preview` and `search_tasks_preview`.

*Are there tools named for users?*
Yes, the Asana connector lists two of them. One is `get_user` and the other is `get_workspace_users`.

*What search tools are on the list?*
The list includes `search_objects`, along with `search_tasks_preview` from the "_preview" group.

*Is there an update tool?*
The listed name that begins with `update` is `update_task`.

*How many tools does the connector have?*
According to its listing, it complements an Asana workspace with 30+ tools for work management alongside a team's existing workflows. The same listing says it lets users coordinate work across teams while connecting AI insights to real deliverables.